Isabel, an architect, built up a body of work on a library renovation in Claude Cowork on her desktop machine. Now that chat and Cowork are one conversation on her account, she wants to keep using that grouped work and asks whether what Claude remembered about it will follow.

The feature involved is Projects. In unified Claude, projects work in every conversation, so the renovation project is usable for a quick question or a longer task.

Memory follows under one condition. When a project moves from her computer to her Claude account, a copy of the project's memory goes with it if memory is on. Isabel should therefore confirm that memory is on if she wants that copy to come along. Some things stay on the computer after such a move, and Anthropic's support article on organizing tasks with projects in Cowork covers which.